An epidemiology postdoc, Kwame, asked an AI tool for an analysis and received a confident number with nothing behind it. He couldn't tell how the figure was produced, so he redid the work by hand. Before spending time on training, he wants to know whether it addresses this problem.

AI Fluency for Scientists (beta) on Claude Academy does. The course states three abilities that a learner has by the end:

- getting help analyzing sensitive data without sharing the data
- asking for answers that can be checked, with the code, assumptions and sources shown
- handing off a whole workflow and testing whether the result can be trusted

The second ability answers Kwame's complaint directly, since visible code, assumptions and sources give him something to verify. The third covers larger jobs that he might delegate later.